**Before and after: editing an OpenAPI schema for Claude structured outputs**

A shipping team already describes its orders in an OpenAPI spec and wants Claude to return the same shape. Structured outputs, a stable Claude API feature, fit this need: the request carries a JSON schema, and the response from a supported model such as claude-opus-5-6 follows it. Because the schema lives in a spec and not in a language type, the team sends it as plain JSON. The same route suits schemas kept in a file or assembled by code at runtime.

Here is the schema as copied from the spec:

```json
{
  "type": "object",
  "properties": {
    "order_id": {"type": "string"},
    "recipient": {
      "type": "object",
      "properties": {"name": {"type": "string", "nullable": true}},
      "required": ["name"]
    }
  },
  "required": ["order_id", "recipient"]
}
```

Here it is ready to send:

```json
{
  "type": "object",
  "properties": {
    "order_id": {"type": "string"},
    "recipient": {
      "type": "object",
      "properties": {"name": {"type": "string"}},
      "required": ["name"],
      "additionalProperties": false
    }
  },
  "required": ["order_id", "recipient"],
  "additionalProperties": false
}
```

Two edits are visible. First, `nullable` is gone. It is an OpenAPI keyword that JSON Schema does not define, and every keyword of that kind has to be deleted. Second, `"additionalProperties": false` now appears twice, once on the outer object and once on `recipient`, since the rule applies to each object at any depth.

A third pass changed nothing in this small example but belongs in the routine: look for schema features that structured outputs don't support and strip them. The Claude API answers a request that contains one with a 400 error.